Linked billing, part of Claude Platform OAuth, has a side that faces the customers of an app rather than its developer. Those customers see three things: an approval page, spend caps, and emails. Anthropic documents each of them for app developers so that a developer can support the people who use the app. Claude Platform OAuth is a Beta Service, meaning prerelease software, so its endpoints, parameters, and behavior can change during the beta, and it might not be suitable for production use.